Priya is in-house privacy counsel at a software company. A large customer has sent its own data contract, and it is full of demands that her operations team would have to absorb. She wants a consistent way to decide what to resist.

The dpa-review skill, in the privacy-legal plugin of Anthropic's claude-for-legal repository, covers this case. When a customer sends its Data Processing Agreement (DPA), Priya's company is the processor, and the skill has Claude run a defensive review. Its reasoning is that customer DPAs try to push operational burden onto the processor. Claude compares each customer ask to the team's playbook. Where an ask falls outside it, the skill tells Claude to push back to the team's standard position from the config CLAUDE.md and to be ready to fall back to the acceptable position.

```
/privacy-legal:dpa-review customer-dpa.pdf
```